**Architecture decision record: the next model for a desktop automation agent**

*Context.* The agent runs on Claude Sonnet 4.5 (`claude-sonnet-4-5-20250929`). A deprecation notice dated September 30, 2026 set that model's retirement on the Claude API for November 30, 2026 and recommended Claude Sonnet 5.5 as the replacement. A sister team's shared library, written for Claude Sonnet 5, was proposed as the starting point.

*Decision.* Adopt Claude Sonnet 5.5 (`claude-sonnet-5-5`). It launched on September 28, 2026 on the Claude API, Claude in Amazon Bedrock, Claude Platform on AWS, Claude Models on Google Cloud (Google managed), and Claude in Microsoft Foundry.

*Consequences for the shared library.* The launch notes listed ways that Claude Sonnet 5 code can break, and the library touches four of them.

1. It declares the earlier computer use tool, `computer_20251124`. Claude Sonnet 5.5 did not accept that tool on the Claude API or on Claude Models on Google Cloud (Google managed), and the agent calls the Claude API.
2. It forces a tool call on the first turn. The `tool_choice` types `any` and `tool` returned a 400 error on Claude Sonnet 5.5, so the forced call has to go.
3. It names Claude Opus 4.7 as the advisor for the advisor tool. That tool rejected Claude Opus 4.8, Claude Opus 4.7, and Claude Sonnet 5 in the advisor role.
4. It sets the thinking type to `"disabled"` for quick steps. Turning off up-front thinking on Claude Sonnet 5.5 took `thinking: {"type": "between_tools"}`, at `high` effort or below.

*Status.* Accepted, with all four fixes due before November 30, 2026.